# Worked example: trading a Claude Code seat between two members on a legacy Enterprise plan

An organization has a Claude Enterprise plan with the legacy Chat and Chat + Claude Code seat types. It mixes the two: people who write code hold Chat + Claude Code seats, which include everything in Chat plus Claude Code access, and the rest hold Chat seats, which provide Claude on web, desktop and mobile apps. All ten of its Chat + Claude Code seats are assigned.

Dana, on Chat + Claude Code, is moving into a role without coding work. Ravi, on Chat, is taking over her coding duties. The Admin wants to exchange their seat types without buying anything.

Changing Ravi first would not work. The **Tier** dropdown offers Chat + Claude Code because it shows the seat types that the plan already owns, but with all ten taken, selecting it leads to a prompt to purchase a seat. The Admin therefore frees a seat first:

1. Open **Organization settings > Members**.
2. Set Dana's **Tier** to "No seat assigned." One Chat + Claude Code seat is now open.
3. Set Ravi's **Tier** to "Chat + Claude Code." He occupies the seat that Dana released.
4. Set Dana's **Tier** to "Chat."

The organization still owns ten Chat + Claude Code seats. Dana has lost Claude Code access by moving to Chat, and Ravi has gained it.

Had one of the ten seats been unassigned, Ravi could have been moved directly with the dropdown. Had the plan owned no Chat + Claude Code seats at all, the option would have been absent until one was purchased.